Before approving a release, a product owner wants to know how firmly a scan's results were checked. The closing part of `CLAUDE-SECURITY-RESULTS.md`, the report from the Claude Security plugin for Claude Code, is headed "What was verified" and answers in one paragraph. It describes the pipeline that produced the findings, the votes each finding survived, and `verification.status` from the stamp, one of the machine-readable files that `render_report.py` generates. If the status is anything other than `"verified"`, the report spec requires a plain-language explanation of what it means and what to do about it, adding "do not bury it." There is also a caveat for a good status. When the status is `"verified"` but one of the researcher agents did not return, the report must say that "verified" does not cover the missing readings.